**Scoping a project: how much of the Managed Agents surface do I get through the SDK if we go with Amazon Bedrock?**

Three resources: agents, sessions and memory stores. That is the set the SDK supports for Claude Managed Agents on Amazon Bedrock, where the product is in beta. In Python they are `client.beta.agents`, `client.beta.sessions` and `client.beta.memory_stores`.

Each resource comes with parameter types of its own, and those types show which fields a request has. For creating an agent, the type is `BedrockAgentCreateParams` (Go names it `anthropic.BetaBedrockAgentNewParams`). When you estimate the work, read these Bedrock types for request fields, because the other Claude Managed Agents guides describe the Claude API and can show different names.